Revoked credentials that work again and newer credentials that have vanished are both expected results of restoring a self-hosted Claude Managed Agents database. A revocation made after the backup is undone, which means you have to repeat it. A key created after the backup is gone. The credentials in question are the environment keys, which workers use to authenticate, and they roll back to the backup's state just as agents, environments, vault credentials, and sessions do.